A two-person startup has finished a contact picker that runs inside Claude's chat, and Leila, the product lead, wants it publicly listed. Their server currently authenticates with a static bearer token, and she asks what to verify before submitting.

The `build-mcp-app` skill in Anthropic's `mcp-server-dev` plugin includes `references/directory-checklist.md`, a pre-flight checklist for submitting to the connector directory. It applies to her project, which is an MCP app: an MCP server that also serves interactive UI widgets.

The skill's main instructions summarize the submission requirements and point to that checklist. Submission requires OAuth or authless (`none`) access, tool `annotations`, and 3–5 PNG screenshots. Static bearer authentication is for private deployments only and blocks listing, so Leila's team has to move to OAuth or authless first and then work through `references/directory-checklist.md`.